**One Claude batch got about 40 percent cache hits, another around 90. Is something broken?**

Probably not, as both numbers sit inside the normal range. With prompt caching in Claude's Message Batches API, users typically see cache hit rates from 30 percent to 98 percent, and where a workload lands depends on its traffic patterns. Hits are best-effort rather than guaranteed, because requests in a batch run asynchronously and concurrently.

To move toward the upper end, put identical `cache_control` blocks in every Message request of the batch, share as much cached content as possible between requests, and keep a steady stream of requests going so that cache entries don't expire after their 5-minute lifetime.